A product manager notices that her team's code is full of TODO comments that never become tracked work. The team tracks issues in Linear, and references shaped like `ABC-123` show up in the project. The claude-automation-recommender skill, included in the Claude Code Setup plugin, reads such references as a sign of a Linear workspace and recommends Linear MCP. MCP, the Model Context Protocol, connects Claude to external tools and services, and this server is meant for teams using Linear for issue tracking.

Besides a detected workspace, the skill gives two more reasons to recommend it: sprint planning, including backlog management, and issue creation from code, with auto-created issues for TODOs as its example. That last case is the product manager's problem.